**I've recomputed the `ui.domain` hash for my remote MCP App three times and Claude still rejects it. I figured it only hashed the hostname, so what could be off?**

The hash covers far more than the hostname. Its input is the entire connector URL string, including the scheme, the path, and a trailing slash if there is one. These two URLs, for example, give different values:

```
https://example.com/mcp
https://example.com/mcp/
```

Hashing a URL that differs from the one Claude actually connects to is a common reason `ui.domain` validation fails. Take the URL exactly as it is configured for the connector in Claude, compute the SHA-256 digest of that string, and use its first 32 hexadecimal characters followed by `.claudemcpcontent.com`.